**Q: Checking my read of the page 1 estimates table in the earnings-analysis template: old vs. new for one year, but only new numbers for the year after?**

Correct. The Updated Financial Estimates table at the bottom of page 1, in the report template of the earnings-analysis skill (anthropics/financial-services), has columns for old estimate, new estimate and change for one fiscal year, then only the new estimate for the next. The template labels them FY2024E (OLD), FY2024E (NEW), Change and FY2025E (NEW), where "E" means estimate. Its rows are revenue, revenue growth, gross margin, EBITDA, EBITDA margin, adjusted EPS and P/E. Changes in revenue growth and the two margins appear in basis points. A note beneath the table dates the old estimates to the prior report.